**If the Claude API throws away Claude Sonnet 5.6's thinking when I send the conversation to a different model, why bother keeping those blocks in my stored history?**

Because the conversation may return. The API drops Claude Sonnet 5.6's thinking blocks from requests to every other model except Claude Opus 5.6, but that doesn't make the blocks useless. As long as you keep sending the full history, Claude Sonnet 5.6 can read its own blocks again once you switch back.

Say turns one to five run on Claude Sonnet 5.6, turn six goes to Claude Opus 5, and turn seven comes back. The API drops the blocks for turn six. On turn seven, Claude Sonnet 5.6 can read them, provided they're still in the history that you send.